Will a vendor's SDK work if the agent never holds the real key? A developer building an aquarium-maintenance scheduler asks this after reading the SDK's constructor, which tests the key against an expected prefix and length.

With an `environment_variable` vault credential in Claude Managed Agents (beta), the variable inside the sandbox contains an opaque placeholder. The real value is inserted at egress, after the client has finished its work, so any local check runs against the placeholder, and this SDK might reject it at startup.

A client qualifies when it does two things: it sends the value verbatim in an outbound request, and it puts it somewhere the credential's `injection_location` enables (`header` for request headers, `body` for the request body). A direct API call that copies the variable into a header meets both on a header-enabled credential. Self-hosted sandboxes don't yet support these credentials.